A second-year graduate student named Tomás has a table of genes that went up or down between two sample groups. His current routine uses three separate steps: sorting columns by hand, building charts in another program, and searching for each interesting gene one at a time.

Claude can cover all three in a single conversation. Once Tomás shares the genomic data and describes what he wants to explore, Claude can analyze differential expression patterns (how gene activity differs between conditions), create visualizations, and search scientific databases to put the findings in context.

Both inputs matter: the data and the description of his goal. He uploads his results as a CSV or TSV file and states his question. For the database searches, he can give Claude access to research databases through connectors.